**`event_delta` and its `event_id`**

`event_delta` is an incremental update to an event that is still being streamed in a Managed Agents (beta) session of the Claude API. These updates are best-effort and may stop early. Each one has an `event_id`, which matches `event.id` on the `event_start` that opened the preview. When the buffered (final) event whose `id` equals that `event_id` is produced, it carries the complete content. Only connections that opt in with `event_deltas[]` receive these updates.